The one-time code in Linked billing, a Claude Platform OAuth beta feature, arrives after a user approves the developer's app. `auth.claude.com` redirects the browser back with the code, and the browser delivers it to the product's back end. The back end sends it to `auth.claude.com` and receives OAuth tokens and the ID of the connection, which ties the customer's Claude organization to the app. Anthropic can then bill that organization for requests the back end makes for the customer.